**Pre-launch checklist for a tenant with both AKS pods and managed identity workloads**

Use this list when one Microsoft Entra tenant calls the Claude API in two ways: from Azure Kubernetes Service (AKS) pods with Entra Workload Identity, and from resources such as VMs with a managed identity. It covers the Anthropic side of Workload Identity Federation, which swaps Entra tokens for Anthropic access tokens.

1. **Resources exist.** Confirm that there is a federation issuer, a service account, and a federation rule. They can come from the Admin API, or from the Claude Console: go to `platform.claude.com/keys/workload-identity`, click **Connect workload**, and follow the **Microsoft Entra** tile.
2. **The issuer accepts both token kinds.** Set `max_jwt_lifetime_seconds` to `86400`, which covers the AKS path and the managed identity path. The wizard leaves it at `7500`.
3. **The team recognizes a lifetime failure.** A token whose `exp` minus `iat` is above the issuer's limit is refused with an opaque `401` `authentication_error` and the message `Authentication failed`. The limit is edited on the **Issuers** tab of the Workload identity page.
4. **The audience is copied, not retyped from memory.** With v2.0 tokens, the rule's `audience` is the client ID (a GUID) of the app registration that represents the Claude API audience. Decode a token and use its `aud` value exactly.
5. **The rule pins `oid`.** Raising the accepted lifetime lengthens the period in which a leaked Entra token can still be exchanged. A tight match on the managed identity's object ID restricts which identities can exchange at all.
6. **The leak response is written down.** If an Entra token leaks, disable the federation rule.